Helen plans strategic accounts for a consulting firm, and her yearly plans lean on corporate overviews and financial reports about each client. Scanning the tools of a Claude add-on, she wants to pick out the ones whose names refer to such reports.

In the D&B Hoovers connector for Claude, those are the four link tools:

- `corporate_overview_link_tool`
- `finance_geo_segment_report_link_tool`
- `financial_health_report_link_tool`
- `standardized_financial_reports_link_tool`

They are easy to spot in the Claude marketplace listing because they come last among the 24 tools and are written in lowercase with underscores, each ending in `_link_tool`. The other twenty use capitalized names such as `ReportingTool`. The listing also names financials and company profiles among the D&B data available within Claude, and account planning among the work the connector is built for.